**Good instructions that never get picked up**

A school admissions app includes a package of detailed steps for handling uploaded PDF applications. Claude doesn't use it when staff ask to pull tables out of a form. The package's one-line summary says only "Helps with files."

The package is an Agent Skill, and that summary is its `description`, a field in the YAML frontmatter of `SKILL.md`. Claude matches a request against the `description` when determining whether to trigger the Skill. The body of `SKILL.md` enters context only after a match. The description must therefore say both what the Skill does and when to use it:

```yaml
---
name: pdf-processing
description: Extract text and tables from PDF files, fill forms, merge documents. Use when working with PDF files or when the user mentions PDFs, forms, or document extraction.
---
```

The first sentence states what the Skill does, and the second states when it applies.